Reviewing a colleague's pull request, Chen notices that the search function wraps the user's question in a one-item list and sends it through the same call that loaded the documents. The project is a Claude agent that answers from technical papers, and Chen wants to know which call goes where.

In the Claude Cookbook tutorial "Claude RAG agents with LangChain v1" (March 14, 2024; Python, `langchain-community==0.0.27`), one LangChain `VoyageEmbeddings` object turns text into vectors in two ways:

```python
from langchain_community.embeddings import VoyageEmbeddings

embed = VoyageEmbeddings(voyage_api_key="<YOUR_VOYAGE_API_KEY>", model="voyage-2")

texts = ["first chunk of a paper", "second chunk of a paper"]
embeds = embed.embed_documents(texts)

xq = embed.embed_query("can you tell me about llama 2?")
```

`embed_documents` takes a list of document chunks while populating the Pinecone index. `embed_query` takes a single search string at retrieval time, and its vector goes to Pinecone's query. To follow the tutorial, Chen suggests `embed_query` inside the search function.